**What replaces an EFS-enabled workspace on Amazon Bedrock?**

*Coming from Claude Platform, where EFS is on for a workspace. What's the equivalent when we serve our customers through Bedrock?*

Use the end customer's Bedrock project. Wherever Claude Platform instructions for Enterprise Frontier Safeguards (EFS) refer to a workspace with EFS on, a platform on Amazon Bedrock substitutes that project. Each end customer who uses EFS gets their own project in your AWS account, linked to a user profile that identifies them to Anthropic.

You turn EFS on by enrolling the project, with its ID in `$PROJECT_ID`:

```bash
aws bedrock put-trusted-access-program-project-enrollment \
  --program-identifier anthropic-efs \
  --project-identifier "$PROJECT_ID" \
  --opt-in enabled \
  --region us-east-1
```

Every EFS request then names both the project and its linked user profile.